Most-favored-nation elections, fee checks and investor reporting at an investment firm can draw on one record of the terms in side letters and limited partnership agreements (LPAs). Claude builds that record by pulling the terms out of those documents into an obligations matrix, which the team works from, as described in Anthropic's guide "The AI investment firm".